# How to lower effort for a routine follow-up with the Claude Python SDK

Per-message effort, a beta feature of the Claude Messages API, switches the effort level in the middle of a conversation. It takes three steps.

1. Append a message with `role: "system"`, empty `content`, and the new level in `output_config.effort`.
2. Send the beta header `mid-conversation-output-config-2026-07-01`. In Python, pass it in `betas` on `client.beta.messages.create`.
3. Keep the request's top-level effort value as it was.

This call to Claude Opus 5.6 holds the top-level value at `high` and uses `low` for a one-sentence summary:

```python
client = anthropic.Anthropic()

response = client.beta.messages.create(
    model="claude-opus-5-6",
    max_tokens=4096,
    output_config={"effort": "high"},
    messages=[
        {
            "role": "user",
            "content": "Plan a migration from SQLite to PostgreSQL in three short steps.",
        },
        {
            "role": "assistant",
            "content": "1. Export the SQLite data. 2. Create the PostgreSQL schema. 3. Import the data and verify row counts.",
        },
        {"role": "system", "content": [], "output_config": {"effort": "low"}},
        {"role": "user", "content": "Summarize the plan in one sentence."},
    ],
    betas=["mid-conversation-output-config-2026-07-01"],
)

for block in response.content:
    if block.type == "text":
        print(block.text)
```

Here the system message follows an `assistant` turn, so `low` begins at the next `user` turn with new input, which is the summary request. Placing it directly after that `user` turn would also make Claude's reply to that turn use `low`.

If the `betas` line is dropped, the API answers with a 400 error. The system message is at index 2 of `messages`, so the text reads `messages.2.output_config: Extra inputs are not permitted`.

On later requests, resend the system message in the same position. It belongs after everything you had already sent when you added it. On models with preserved thinking, inserting it earlier, moving it or removing it invalidates the thinking blocks that come after it.